To stop Claude from opening with pleasantries, the developer of a C# wine-pairing kiosk writes the first words of the answer himself, "Pair this with," and appends them as if the model had already said them. It worked on Claude Sonnet 4.5. On Claude Sonnet 5.6, the kiosk gets 400 errors.

The trick is called prefill: ending the message list with a partly written assistant turn for the model to continue. Claude Sonnet 5.6 doesn't allow it. A Messages API request whose `Messages` (the C# and Go name; `messages` in other languages) ends with a prefilled assistant turn can return a 400 error.

The repair is to delete that last assistant entry so the list ends with the customer's user turn. His wish about the opening words can go into the user message as a plain instruction instead.